A pilot of a library catalog-search helper has ended. The engineer wants Anthropic to lose access to the bucket, yet she hesitates, fearing that removing the infrastructure will destroy the stored files as well.

For a customer-held Amazon S3 bucket used with Enterprise Frontier Safeguards (EFS) on Claude Platform, access ends when the CloudFormation stack, named `anthropic-storage-<RoleDigest value>`, is deleted. Before doing so, she should read "Stop using your bucket" in Anthropic's documentation.

Deleting the stack does not empty anything. The bucket remains, and so do its bucket policy, its lifecycle rules and the KMS key that encrypts it. Retained data stays in the bucket until the library deletes it. If the goal is also to clear that data, that is a separate step for the library to take.